**Repository settings that Claude Code cloud sessions ignore**

A repository's flag and plugin delivery settings carried less weight in Anthropic-hosted cloud sessions after the November 17, 2026 release, Claude Code 2.1.327, which had those sessions ignore more of them. One variable was capped so that its effect went no further than `DISABLE_TELEMETRY`. That variable is the repository's `CLAUDE_CODE_DISABLE_NONESSENTIAL_TRAFFIC`.